The prompt for a chemistry homework helper ends with "double-check your answer" and "re-verify before responding." A developer added those lines while the app ran on an earlier model. Now that it runs on Claude Opus 5, he is reviewing the prompt for cost and wonders whether the two lines still earn their place.

He should take them out. Claude Opus 5 catches and fixes its own mistakes well without prompting, so both lines request a re-check that the model already performs. The instructions compound with the model's own behavior: they add cost and do not improve the results. A prompt for Claude Opus 5 should avoid instructing re-checks of this kind, just as it should avoid explicit instructions to add a verification step.